Signing in to an Enterprise Admin Console organization from Claude Code removes some features for as long as the developer stays signed in. Remote Control, cloud sessions, voice mode, and connectors from the developer's claude.ai account aren't available during that time. Anthropic listed this limit when it announced the console's beta support for Claude Code on November 20, 2026.